About 60% fewer output tokens and a better result came from Claude Opus 5.5 at its lowest effort setting when a customer compared it with Opus 5 at high effort (effort sets how hard Claude works). That customer, quoted on the Claude Platform page, ran the comparison on its own BigFinance Bench. It also noted denser slides that sit closer to industry standards, and answers that are briefer and better structured.